**Saw "Receiving end does not exist" in Claude Code when it tried to use Chrome. That's pretty cryptic. What's the receiving end, and how do I get it back?**

The error comes up when the service worker of the Claude in Chrome extension, the extension's background process, has gone idle. To recover, run this command at the Claude Code prompt:

```text
/chrome
```

Then select "Reconnect extension" from the menu. There is a version caveat: before Claude Code v2.1.290, that option didn't restart a failed connection. If you run an earlier release and the browser tools don't return, update Claude Code.